**A usage dashboard that went quiet**

Farah, a site reliability engineer, tracks her company's Claude Code activity on a monitoring dashboard. In early December the charts dropped sharply for developers who work on remote servers or in WSL, though those developers were as busy as ever.

The cause was a renamed label. Claude Desktop v18.19841.1 (2026-12-01) changed the OpenTelemetry `service.name`, the attribute that identifies where telemetry comes from, for Code sessions. When no service name is set, the value went from `claude-code` to `claude-code-desktop`. An unset service name is often the case on SSH hosts and in WSL, which matches the developers who vanished from her charts.

Farah updates every dashboard, alert and filter that matches `claude-code` so that it also matches `claude-code-desktop`. She keeps the old name in each rule and adds the new one beside it.